In an interactive fiction app, text appears word by word as Claude writes it. The developer marks a turn as successful once the status code is 200 and counts on the SDK's automatic retries for everything else. Now and then a half-finished scene gets saved as if it were complete.

With a streaming response from the Claude API, delivered over server-sent events (SSE), an error can occur after the API has already returned 200. The standard HTTP error mechanisms no longer apply at that point. The failure arrives as an error event inside the stream.

The SDK doesn't retry an error in a stream, so the app's own code has to catch it. Error handling belongs around the code that reads the stream, not only around the call that opens it. The app should save a scene only after the stream ends without an error, and otherwise discard it or send a new request.